A recruiter's job-posting writer runs on the Claude API, and its developer has quietly trimmed the list of speed ideas down to three favorites. The head of recruiting had asked for one particular change to be tried, and it has vanished from the list without comment.

The plan for a measured latency search draws its list differently. A lever is any change that might cut the wait, and three kinds go in: every lever that fits this workload's shape, anything the user named, and any newer lever that existing guidance does not yet name. The recruiter's request goes back on the list under the second kind.

Levers left out are recorded too, one line each, with the reason beside the lever. Where the reason is "not available", it is confirmed on that lever's fetched documentation page, never on a cached availability table alone.